**We route Claude Code through Claude apps gateway, yet I still see developer laptops contacting Anthropic directly. What's that traffic, and how do I stop it?**

Two likely causes are WebFetch hostname checks and version checks. In a Claude apps gateway deployment, developers' Claude Code CLIs still send both kinds of check to Anthropic from their own machines. They stop when `CLAUDE_CODE_DISABLE_NONESSENTIAL_TRAFFIC=1` and `skipWebFetchPreflight: true` are set. Plugin marketplace requests are a separate category with their own off switches. The first registration of the official `claude-plugins-official` marketplace isn't stopped by `CLAUDE_CODE_DISABLE_NONESSENTIAL_TRAFFIC=1`. It needs a managed marketplace list (`strictKnownMarketplaces` or `blockedMarketplaces`) or `CLAUDE_CODE_DISABLE_OFFICIAL_MARKETPLACE_AUTOINSTALL` set to `"1"` in the managed `env` block.